Starting points rather than final work product are what law students get when they run `/client-intake`, `/draft`, `/memo`, `/research-start`, `/status` and `/client-letter`, following a start-of-semester `/ramp`. Their supervising professor gets a configured clinic context from a single run of `/cold-start-interview`, and reviews student work through `/supervisor-review-queue` when formal review has been enabled. This split of commands by role comes from Claude for Law School Clinics, a plugin in the anthropics/claude-for-legal repository.